Rafael stores skill folders in S3, one per session. After creating his agent he reads the response, sees the placeholder in the folder address still unreplaced, and suspects a typo.

Nothing is broken. In Claude Managed Agents on Amazon Bedrock (beta), an `s3_mount` skill is an S3 folder of skills, mounted read-only in the session's sandbox. The returned agent object shows the template variable `{session_id}` in `s3_uri` as written, because the service substitutes each session's own ID only when that session is created. The returned `s3_uri` also has exactly one trailing `/`:

```json
{
  "type": "s3_mount",
  "mount_path": "/mnt/skills",
  "region": "us-east-1",
  "s3_uri": "s3://acme-skills/sessions/{session_id}/"
}
```

Rafael's comparison code adds the trailing `/` before checking for equality. This entry requires S3 folders and files to be turned on for the account; otherwise any request naming it fails with a 400 error.